**Work started for a subagent that no longer exists**

A client that launches every tool call it sees can end up doing work that has already been called off. In Claude Managed Agents with async tools, the server may close a subagent's call, and a copy of its error result usually shows up on the primary thread's stream, at times before the call's own event. Record results as they come and skip calls that have one. Also skip calls whose thread has terminated, which you learn from `session.thread_status_terminated`.